**`addPlugins` folders persist for the session**

`addPlugins`, the `reloadPlugins()` option that loads extra plugin folders into a running TypeScript Agent SDK query, has a lasting effect: an added folder remains part of the session. Each later `reloadPlugins()` call makes Claude Code reload that folder together with the other plugins, and the folder is not passed in `addPlugins` a second time. The option works with Agent SDK v0.3.301 or later and Claude Code v2.1.301 or later.